Picking up where the previous run stopped is possible when Claude Academy enrollments, each one member's record in one course, are listed starting with the one that changed longest ago. A Claude Enterprise organization without HIPAA readiness enabled gets that sequence from the Admin API by sorting on `updated_at` in ascending order. With Anthropic's Python SDK and an Enterprise Admin API key holding the `read:academy` scope, the method is `client.organization.academy.enrollments.list`:

```python
client = anthropic.Anthropic()

for enrollment in client.organization.academy.enrollments.list(
    order_by="updated_at", order="asc", limit=1000
):
    print(enrollment.course_id, enrollment.updated_at.isoformat())
```